**Q: In Anthropic's Verifiable React sample, "verification" is just another word for running unit tests and the type checker, right?**

No, the sample separates those jobs. Verifiable React, the Vite + React todo app in the anthropics/cwc-workshops repository, defines verification as "runtime observation at the surface." In practice you run the thing, drive it, and read what it actually shows.

Its README assigns tests and typechecks to CI. A verifier has a different job, which is to confirm that the real artifact behaves. The app builds that philosophy into its architecture, so that an AI agent can check each piece at runtime.